**Can a brace be supplied to nudge Claude toward JSON?**

Suppose a prompt places `{` at the start of Claude's reply to steer it into JSON, and its author now wants to attach a schema too. The pre-written opening has to be removed first. On the Claude API, a request that sends a schema in `output_config.format` is using JSON outputs, and beginning the response on Claude's behalf, known as message prefilling, is incompatible with that feature.